**Is the literature search still running?**

Graduate students using a research assistant keep reloading the page. Behind the scenes, the Claude agent is calling a search tool, then a fetch tool, then search again, and the students see no text for many steps. The developer considered printing a generic "still working" line on a timer.

A Claude API application can ask the agent itself to report. The technique has two parts:

1. Count the silent tool-calling steps, meaning the steps in which Claude calls a tool and sends no update for the user.
2. Send a turn-scoped system message, a system message scoped to a turn, that asks Claude for an update.

The count tells the application that the agent has gone quiet, and the message requests real progress information. Anthropic's thinking example "Reminding a quiet agent to send progress updates" shows this approach.